A support widget that renders Claude's words as they arrive, an agent that acts on a tool call before the response ends, a chat that resumes after a stream stopped early, and a service following a Managed Agents session's events (beta) all share one exposure. In each, a response in progress can be stopped for a possible policy violation by the safety classifiers that check it during streaming. On Claude Platform, a stream that ends this way is a streaming refusal.